# Troubleshooting Claude Code Auto Mode: Snippets, Installs, and Public Repos

Claude Code's auto mode passes tool calls to a classifier that blocks actions it judges irreversible, destructive, or aimed outside your environment. The three cases below all trace back to `autoMode.environment`, the list of natural-language entries describing your infrastructure.

**Symptom: posting a snippet to a paste or gist service is treated as external.**
Public paste and gist services sit outside the trust boundary by default. If your team shares code through one, name it in the Internal sharing / snippet hosting entry.

**Symptom: a package install from a public registry is blocked.**
Look at the Internal package registry entry. Once it names a private npm, PyPI, or other registry, the classifier expects installs to route through that registry and blocks installs that bypass it for a public one. Point the install at the registry you named.

**Symptom: an open-source repository is treated as private.**
Private is the classifier's assumption unless it has evidence of public visibility, such as the remote host and repository name. You can state the fact yourself, either in the Repository visibility entry or in your message to Claude.

An entry for each case could read:

```json
{
  "autoMode": {
    "environment": [
      "$defaults",
      "Internal sharing / snippet hosting: gists on github.example.com",
      "Internal package registry: npm at artifacts.example.com",
      "Repository visibility: github.com/acme-corp/widgets is public"
    ]
  }
}
```

**Symptom: an edit seems to change nothing.**
Run `claude auto-mode config` after saving and see whether the rules contain your entries. If they are missing, check where the block lives: `autoMode` is not read from a project's `.claude/settings.json` or `.claude/settings.local.json`, so move it to `~/.claude/settings.json`.